**Never on durable storage, yet outside ZDR**

A conversation that exists only in memory and disappears within an hour of its last use might look as though it qualifies for ZDR. On the Claude Messages API it does not. The feature with that handling is message threads, the beta turned on by the `thread` request field and the `message-threads-2026-08-12` header. The API encrypts each thread with a server-managed key, keeps it out of durable storage entirely, and removes it at most 1 hour after it was last used. Message threads are still classed as not ZDR eligible.